# Code review: a custom tool named `wait` in an async tools conversation

**Context.** The change under review affects a Claude Messages API integration that uses async tools and declares the wait tool in `tools`. Its `messages` contain running results (`tool_result` blocks with `status: "running"`). The change defines a custom tool called `wait` mid-conversation through a `tool_addition` block. Requests then failed with the 400 error `must leave the wait tool available after its last message`, and the author appended this block in a `system` message:

```json
{
  "type": "tool_addition",
  "tool": { "type": "tool_reference", "name": "wait" }
}
```

**Comment 1: the reference won't help yet.** Defining a custom tool named `wait` replaced the wait tool, and a custom tool with that name never counts as the wait tool. A later reference to `wait` can't bring the real one back while the custom definition stands.

**Comment 2: rename or remove.** Choose another name, apply it in every block that defines the custom tool, and rename its earlier calls in `messages`. If Claude never called it, deleting the block works too. Should a `tool_removal` block also have withdrawn the wait tool, add it back as well.

**Comment 3: keep the entry in `tools`.** Don't try to define the wait tool inside `tool_addition`. That block can only reference the existing entry by name.

**Comment 4: plan for side effects.** The rename or removal edits a `system` message. For conversations where that message was already sent, the prompt cache is invalidated from there onward, and later thinking blocks can fail the prefix check. Conversations on a message thread need a replay in a new create request.